**So the server added a file to an MCP-served skill after my host loaded it. What's the proper way to get access, and what should the user see?**

Refresh the skill's entry, the record holding its frontmatter and `resources` manifest, by calling `skills/get` with the URI of its `SKILL.md`:

```json
{
  "jsonrpc": "2.0",
  "id": 5,
  "method": "skills/get",
  "params": {
    "uri": "skill://pdf-processing/SKILL.md"
  }
}
```

Under SEP-2640, the MCP Skills Extension (Final, created 2026-04-23), the new file is readable only under the refreshed entry. Because the `resources` set has now changed, any persisted approval bound to the skill's content is revoked, and the host must obtain it again. Hosts SHOULD expect this sequence. They SHOULD tell the user that the skill has changed and needs re-approval instead of reporting a read error.